A long outage at a hosting provider left Kwame's trace collector unreachable, and the Claude API stopped delivering to it, giving the reason `sustained_failure`. Kwame, a freelance systems administrator, wonders whether he must register everything again.

He doesn't have to. In the Claude API's beta Telemetry Destinations, every automatic disable of a destination (an OpenTelemetry destination registered for an organization) is reversible. He sends an update that sets `state` to `enabled`:

```
POST /v1/organizations/telemetry_destinations/{destination_id}
```

The same holds for the other automatic reasons, `invalid_address` and `redirect`. A second rule matters if Kwame keeps delivery off for now: an update that sets `disabled` on a destination that is already disabled keeps its existing reason. His destination would still show `sustained_failure`, and the reason would not turn into `caller`.